**Objects are appearing under `slab/` and `media/` in our bucket. What are they, and does Anthropic read them back with the same role that wrote them?**

Those two prefixes hold your Sealed Safety Data, which Enterprise Frontier Safeguards (EFS, in beta) customer-owned storage keeps in an Amazon S3 bucket in your own account. Anthropic writes it there through the IAM role whose name ends in `ingest`.

A separate role, ending in `read`, handles reading. It covers one more prefix than `ingest` does: it reads under `slab/`, `media/` and `slab-manifest/`, and it lists those three prefixes. Both roles' permissions also apply to the same prefixes under `safeguards-data/`, such as `safeguards-data/slab/`.